**Which property selects fast mode?**

*Claude Opus 5.5, C# SDK. Need fast mode on an existing `client.Messages.Create` call. Separate model ID? Different method?*

Neither one. Fast mode is a property on the request you already build: set `Speed` to `Speed.Fast` on `MessageCreateParams` and keep calling the regular, non-beta `client.Messages.Create`.

```csharp
var response = await client.Messages.Create(new MessageCreateParams
{
    Model = "claude-opus-5-5",
    MaxTokens = 4096,
    Speed = Speed.Fast,
    Messages = [new UserMessageParam { Content = "Hello" }],
});
```

The model ID remains `claude-opus-5-5`. If you later switch models, confirm that the new one supports fast mode first. Both `Speed` and `MessageCreateParams` are defined in `Anthropic.Models.Messages` and, under the same unprefixed names, in `Anthropic.Models.Beta.Messages`. In Anthropic 13.1.0, importing both namespaces makes those names ambiguous (CS0104), so use the non-beta types for this call.